`state_changes` and the `browser_state` block that contains it are omitted, not sent empty, when there is nothing to say. In the Claude API's browser use tool (`browser_toolset_20260801`), `browser_state` reports tabs and `state_changes` reports a call's side effects. An empty `state_changes` array is rejected, so drop the field; to report no tab state, drop the whole block. Where the block does appear, it must be in a `tool_result` answering a browser member call, once at most, and never in a result with `is_error: true`.